The `@modelcontextprotocol/sdk` package, together with a Node.js-compatible runtime, is the only hard requirement for building a Claude Code channel, which is an MCP server that pushes events into a session. Bun, Node and Deno all work as the runtime. Channels are in research preview, and Team and Enterprise organizations must explicitly enable them.